For a marketing campaign, a user might ask Claude for Meta ads, banners, images, carousels, or social posts, and might also want motion: animated posts, video overlays, or motion graphics. All eight of these output types appear in the Claude marketplace listing of a single design plugin. The plugin that can create them is Moda - Slides and Designs.